**Context in customer experience agents: the problem behind Cresta Conductor**

A customer's message often leaves out what an AI agent needs in order to answer it. One customer asks for a refund and does not say which purchase they mean. Another reports a billing problem and a login issue in the same message. A third requests a refund after the return window has closed. To respond correctly in cases like these, an enterprise customer experience (CX) agent may need to check what the customer bought, the refund policy, the account history, or the payment status.

Cresta, a CX company profiled by Anthropic on October 5, 2026, sees such interactions at volume. Its platform runs AI agents that handle conversations on their own, supplies real-time guidance to the human agents working next to them, and surfaces conversation intelligence that points the business to where it can improve.

Interactions of this kind force design decisions on any organization that builds and maintains CX agents. The organization has to determine what knowledge the agent requires. It has to determine which systems the agent must be able to reach. It also has to determine where the agent may behave flexibly and where it should be deterministic, following explicit business rules with controlled tool behavior. Cresta wanted that judgment to be available to more teams, so that each one would not have to begin from nothing. The result was Conductor, an agent built on the Claude Agent SDK that helps developers build and improve other agents.